**Q: How do I close a nonconformance report with the `ncr-writeup` skill, and will it ever close one on its own?**

In Claude for Manufacturing, closing a nonconformance report (NCR) is the user's decision and never the skill's. You say something like "close NCR-2026-0141." The skill then has Claude read that NCR's row in the Quality Register, set `status: closed` with `closed_at` and `closed_by` as you gave them, and republish. The NCR leaves every open count and moves to the closed section.

Claude is also told to say that this closes the NCR in the register only. The NCR in the plant's quality system is closed by whoever owns it.